# Collector or request header: where to read cost by usage tag

Usage tags (beta) in Claude Desktop on 3P are labels that an administrator defines and users fill in, such as a `client` tag at an organization that bills its work to clients. A tag's value can reach two places, and one tag can use both.

**Choose the collector if you analyze exported usage metrics.** Once the export is set up, the collector gets each value as an attribute named `claude.project.` plus the tag's name. A `client` tag appears as `claude.project.client`, and that name holds for tags on chats and sessions as well as projects. Summing the `claude_code.cost.usage` metric by `claude.project.client` gives cost by client.

**Choose a header if cost is measured at your gateway or model provider.** Add a `header` field to the tag, which needs Claude Desktop 19.28495.1 or later:

```json
{
  "usageTags": [
    { "name": "client", "required": true, "header": "X-Client" }
  ]
}
```

Every model request from a tagged chat, task, or Code session then includes the value, as in `X-Client: Acme`. This route works with or without a collector.

**Weigh these limits before relying on the header:**

- A Code session that a launcher starts doesn't send it.
- If `inferenceCustomHeaders` or a credential helper already sets a header of the same name, the tag's header replaces it on tagged requests. Untagged requests keep the original.
- The content is the user's own choice, so the gateway shouldn't grant access based on it.
- The header must not be one that carries a credential, such as `Authorization`.